**Watching and feeding a Claude Code channel from curl**

To test both directions of a Claude Code channel locally, the example server `webhook.ts` lets you watch outgoing messages as they arrive and send incoming ones from a terminal. Live watching works through an SSE stream that stays open, served at `GET /events`. Sending in works through `POST`, where the server checks who is sending and answers 403 to anyone outside its allowlist. The value that it checks is the `X-Sender` header. A channel is an MCP server that delivers events to a session, available in research preview; Team and Enterprise organizations enable it explicitly. The TypeScript gate reads:

```ts
const allowed = new Set(['dev'])

const sender = req.headers.get('X-Sender') ?? ''
if (!allowed.has(sender)) return new Response('forbidden', { status: 403 })
```